**Why unlinking must happen in the Console after an archive**

The unlink endpoint of Linked billing (Claude Platform OAuth, beta) depends on the app's operator service account, so it can't remove connections once that account is archived. Each linked customer has to be unlinked through the Claude Console instead, before a replacement account is set up. Schedule the work with customers ahead of unlinking, since relinking requires someone who holds the Admin or Billing role at each customer. This is how recovery from an archived operator service account begins.